**An engineer moved into our RBAC group mid-month. If I filter the Claude cost report by that group, does all her spend for the month now count toward it?**

No, matching follows membership on the day of use. On the Claude API's `GET /v1/organizations/analytics/cost`, `rbac_group_ids[]` matches a row when the user belonged to any listed group on the UTC day the usage occurred, so days before she belonged don't match. Usage with no group attribution never matches. Pass tagged IDs (`rbac_group_...`) or bare group UUIDs. The filter can't be combined with grouping by a tag.

The endpoint is in beta (`anthropic-beta: analytics-usage-cost-2026-08-24`), needs a `read:analytics` or Admin API key, and isn't available to organizations with HIPAA readiness enabled.